An accounts payable clerk notices that Claude asked which account to post against for one bill and did not ask for another, and he wonders what decides it. The tres-invoice-bill-matching skill in the TRES Finance plugin for Claude Code sets a resolution order for the deposit account, which is the general ledger (GL) account in the connected ERP.

Claude is told first to read `erpBills.results[].depositAccount.id`, or `erpInvoices.results[].depositAccount.id` for an invoice. Users typically already picked an account when they created the item in the ERP, so a non-null id becomes `depositAccountId` with no prompt and the account is just mentioned in the summary. If no account is pre-set, Claude queries:

```
integrationAccount(integration: <erpId>, first: 100)
```

It then lists the ASSET-type accounts (cash, wallet and crypto GL accounts) by number and captures the `integrationAccount.id` that the clerk chooses.